Get Skill Usage is an analytics endpoint of the Claude API that reports per-skill usage for an organization, sorted by skill name and paginated with a cursor. A client calls it with an HTTP GET request:

```
GET https://api.anthropic.com/v1/organizations/analytics/skills
```

Two conditions govern access. The organization must be on a Claude Enterprise plan, and the API key that sends the request must have the `read:analytics` scope.